**Q: I expect the report from Anthropic's design-critique skill is just an unranked list of everything wrong with my screen. Is it?**

No. The output template of this Design plugin skill is a Markdown report with seven sections: Overall Impression (a 1-2 sentence first reaction), Usability, Visual Hierarchy, Consistency, Accessibility, What Works Well, and Priority Recommendations. What Works Well holds positive observations, and Priority Recommendations ranks three changes, starting with the most impactful, each with why and how:

```markdown
### Priority Recommendations
1. **[Most impactful change]** — [Why and how]
2. **[Second priority]** — [Why and how]
3. **[Third priority]** — [Why and how]
```